**Q: Lots of individual grades shifted when we re-scored our Claude app's eval variants under a corrected rubric. Does that alone force a restart?**

A: The count of moved cases is worth recording, but in an eval hill-climb (`/claude-api hillclimb`) the decision rests on two checks. Is the variant that was best before the grader fix still the best? Did its lead over baseline hold? If both answers are yes, keep going from where you are. If the ranking flipped, or the lead collapsed into noise, the earlier rounds were tuned to the wrong signal. In that case, put the old and new grades side by side in a before/after table, show it to whoever owns the decision, and propose restarting the loop from baseline.